**Clearing claude.ai cookies and other sign-in fixes**

Clearing the browser's cache and cookies for claude.ai, and signing out of a Claude account before signing in again, are both remedies for a Claude browser extension that refuses to install or log in. The subscription needs checking as well: it must be an active Pro, Max, Ultra, Team, or Enterprise plan. Members of a Team or Enterprise organization have one extra step, which is asking their admin whether Claude in Chrome has been enabled for the organization.